Work that should repeat on a timetable, work that has to continue after the laptop is shut, and several jobs running side by side are all covered by features Anthropic lists for Claude on its product overview. Recurring work is set up as a scheduled task, with the user picking the schedule, and simultaneous jobs run as parallel tasks. Short questions still get quick answers, and anyone who prefers speaking to typing can use Claude's voice feature.